**Keeping a Claude mistake from recurring in other Slack threads**

Telling Claude Tag that it got something wrong repairs the current thread and nothing beyond it, so the same mistake can turn up when a teammate starts a new thread. For the fix to reach everyone's future threads, Claude has to store it in channel memory, the set of things it has saved about the channel. Follow the correction with `@Claude update your memory for this channel so this doesn't happen again.` and Claude saves it.